**Old versus new ID in a rotation event**

*Q: On a rotation event for a Claude Code agent proxy credential, is `credential_id` the old one or the new one? What are the "repointed" numbers?*

It's the new one. In the `ccr_agent_proxy_credential_rotated` activity from the Compliance API's `GET /v1/compliance/activities`, which records a credential's secret being replaced:

- `credential_id` is the replacement credential.
- `previous_credential_id` is the credential that was replaced.
- `destinations_repointed` counts the agent proxy destinations (servers a rule can send allowed requests to) that referenced the old credential and now reference the replacement.
- `rules_repointed` counts the agent proxy rules that switched the same way.

Both IDs look like "apc_01HX...". Use `previous_credential_id` to connect the replacement to the old credential's earlier events.